`workflow_run.status_running` is emitted by a dynamic workflow run in Claude Managed Agents when it resumes after a budget pause. Its counterpart, `workflow_run.status_idle`, is emitted earlier, when the session budget pauses that run. Each run that the budget pauses gets both events, idle first and running second. The resume follows an accepted update that sets the session's budget above the consumed list cost or removes it.